"Cache with TTL" is the strategy that the Zoom plugin's oauth skill, in Anthropic's knowledge-work-plugins repository, recommends for Zoom S2S OAuth and Chatbot tokens. TTL means time to live, the period after which a cached entry expires. The app stores the access token in Redis with a TTL matching the token's expiration and shares that single token across all requests. The skill warns against requesting a new token on every API call.